Leftover git history or a cached result can hand a Claude agent a hint from an earlier eval run. Stale files, rows and env vars are just as troublesome, because shared state carries one case's side effects into another case's score and makes the outcome order-dependent. A harness avoids all of this by starting each repetition of each case, written (case, rep), from a fresh environment. The requirement is known as clean, isolated state per trial.